The outreach-composer skill in Anthropic's Small Business plugin sets a default length and duration for each kind of message sequence. Cold outreach gets 4 messages over 3 weeks. Warm or referral outreach gets 3 messages over 2 weeks. A post-meeting follow-up is 2 messages over 10 days, and re-engagement of a quiet customer is 3 messages over 4 weeks. For structure by scenario, the skill has Claude read `reference/sequence_patterns.md`.